Claude supports plant reliability at TAMKO Building Products, according to CEO David Humphreys in an Anthropic customer story. It reads the shingle maker's process data together with the notes that operators and technicians type up during each shift, works out which alarms actually matter, and hands every plant leader the top three issues each morning. Humphreys also said Claude calculated how long each equipment component typically lasts before it fails. That took about 24 hours, whereas outside help, by his estimate, would have taken months.